`[]anthropic.ContentBlockParamUnion` is the slice that gathers tool results during each pass of a tool-calling loop in the Anthropic Go SDK. A pass calls `client.Messages.New`, records the reply with `message.ToParam()`, and runs every `anthropic.ToolUseBlock` found. A non-empty slice is spread into `anthropic.NewUserMessage(toolResults...)` for the next pass, while an empty one ends the loop.

```go
messages = append(messages, message.ToParam())
toolResults := []anthropic.ContentBlockParamUnion{}
for _, block := range message.Content {
	switch variant := block.AsAny().(type) {
	case anthropic.ToolUseBlock:
		out := runTool(block.Name, variant.JSON.Input.Raw()) // your function
		toolResults = append(toolResults, anthropic.NewToolResultBlock(block.ID, out, false))
	}
}
if len(toolResults) == 0 {
	break
}
messages = append(messages, anthropic.NewUserMessage(toolResults...))
```